"Hook 5 -> source work 20 -> discussion 15 -> exit 10" is the kind of one-line arc that lets a teacher see a lesson's shape before any detail. In the `k12-lesson-plan-creation` skill from anthropics/k12-teacher-skills, it sits beside the grade band, time, materials and plainly worded C3 Framework inquiry focus in the social studies plan's "At a glance" opening. A `special` callout there carries the standard word for word, and no other place does: later mentions use its code and a short gist.